On a quiet Friday, the only lawyer at a logistics firm decides to check whether any suggested changes to her contract positions have piled up. She has had no notification and is unsure what happens if nothing is waiting.

She can run `/commercial-legal:review-proposals` from Anthropic's Commercial Counsel plugin (`commercial-legal`, in the anthropics/claude-for-legal repository). The `review-proposals` skill tells Claude to begin by loading the playbook-monitor agent, which is where playbook update proposals come from, and running that agent's Step 5, the review and approval flow. The skill works from a pending proposals file. If that file does not exist, or exists but is empty, the skill has Claude respond "No pending proposals. Playbook is up to date." and go no further.